A developer at a video-rendering service wants one log-analysis agent on Amazon Bedrock. Most of its runs should act under a standard IAM role, while occasional runs need a different role. Her first idea is to create a duplicate agent for each role.

Claude Managed Agents on Amazon Bedrock (beta) makes the duplicates unnecessary. Creating an agent there requires `execution_identity`, which names the IAM role that the agent's sessions run as. A session may name another role, and then it runs as that one. She sets the standard role on the agent and names the other role on the sessions that need it.

The field is `executionIdentity` in Java and PHP and `ExecutionIdentity` in C# and Go. Its format, along with sample requests, appears in AWS's "Run your first agent on Amazon Bedrock AgentCore Runtime" at https://docs.aws.amazon.com/bedrock/latest/userguide/claude-managed-agents-bedrock-first-agent.html.